Claude Managed Agents, in beta, does more than run the agent loop and tools for a developer. It reads the files the developer uploads, and it includes prompt caching and compaction as built-in features. It is the alternative to the Messages API, where the developer writes each request and any agent loop directly.